The beta Messages method, for example `client.beta.messages.create`, is where Claude Platform's client-side fallback middleware takes effect. That middleware is a beta SDK feature that retries refusals on a developer's list of fallback models. Any call made outside the beta namespace passes through it untouched, so a refusal on such a call gets no retry. There is a second way to disable it: when the fallback list is empty, the middleware is off.